The citation rule of the breakdown-diagnosis skill in Anthropic's Claude for Manufacturing plugin applies to every candidate cause, meaning each possible explanation offered for a machine failure. Each one has to carry the specific evidence behind it, and that evidence includes the specific prior work order numbers. The stated reason is that the technician can then read what was actually done last time instead of taking a ranked list on trust.